**How the C# MCP client supports Python, Node.js and .NET servers**

Model Context Protocol (MCP) servers written for Python, Node.js or .NET all work with the C# example client, which decides how to start one from exactly one command-line argument. A path ending in `.py` is run by `python`, and one ending in `.js` by `node`. A directory that exists, or an existing `.csproj` file, is started with `dotnet run --project <script> --no-build`. Other input, including zero or several arguments, raises `NotSupportedException` with the message "An unsupported server script was provided. Supported scripts are .py, .js, or .csproj". This mapping is the job of the client's `GetCommandAndArguments` function:

```csharp
var (command, arguments) = GetCommandAndArguments(args);
```